**Q: During `/claude-api build-eval` I was asked which extras I cared about for my Claude app, and I picked latency and tool-call count. Where does that choice end up? My teammate is also wondering why she can't see output length anywhere.**

Your picks are stored as `perf_fields` in `_state.json`. Those extras are the side-channel metrics, the per-case measurements that accompany the output quality grade.

Whatever lands in `perf_fields` appears in two places: as columns in the report's full viewer, and in the status table of hillclimb, which you use when iterating to improve results against the eval. Metrics that you didn't pick are not shown there. That explains what your teammate noticed: you chose latency and tool-call count, so those get columns and output length does not.